Developers working with the Zoom Meeting SDK on Web, Mobile, Desktop and Linux tend to ask the same questions again and again, on topics such as signatures, join failures, captions, waiting rooms, raw recording and performance. A checklist of those recurring questions ships with the partner-built Zoom plugin for Claude in the anthropics/knowledge-work-plugins repository on GitHub. It sits among the references of the plugin's meeting-sdk skill under the title "Forum-Derived Top Questions (Meeting SDK)".